Documentation, tests, pull request reviews and technical debt kept pulling developers away from the problems that matter most on a healthcare platform. Relieving engineers of that repeatable work was the original reason Doctolib adopted Claude Code, according to Anthropic's case study of the company. In the account of Doctolib Staff Product Manager Jean-Claude Kuo, valuable engineering time had been going to such tasks when it could have gone to solving complex healthcare challenges.